**URL source blocks in the Anthropic Python SDK**

URL source blocks, which give a URL as the source of an image or a PDF, were added to the Anthropic Python SDK in version 0.48.0 on 2025-02-27. Both content types were already supported by then. Image inputs in messages dated from version 0.17.0 (2024-03-04), and PDF support dated from version 0.38.0 (2024-11-01).